A subtitle-editing studio has scripts that name different Claude models, some recent and some older. Before turning each script into a saved, reusable assistant, the developer needs to know which model IDs can stay as they are.

Claude Managed Agents (beta) stores such a setup as an agent, whose required `model` field names the Claude model that powers it. The supported IDs, grouped by family, are:

- Fable: `claude-fable-5-2`, `claude-fable-5-1`, `claude-fable-5`
- Mythos: `claude-mythos-5-2`, `claude-mythos-5-1`, `claude-mythos-5`, `claude-mythos-preview`
- Opus: `claude-opus-5-6`, `claude-opus-5-5`, `claude-opus-5`, `claude-opus-4-8`, `claude-opus-4-7`, `claude-opus-4-6`, `claude-opus-4-5-20251101`
- Sonnet: `claude-sonnet-5-6`, `claude-sonnet-5-5`, `claude-sonnet-5`, `claude-sonnet-4-6`
- Haiku: `claude-haiku-5-5`, `claude-haiku-4-5-20251001`

A script that uses `claude-sonnet-4-6` keeps its model, since that ID is on the list. Two entries carry a date suffix: `claude-opus-4-5-20251101` and `claude-haiku-4-5-20251001`.